**"Path with spaces" in Claude Code plugin commands**

"Path with spaces" is one of the troubleshooting entries for `${CLAUDE_PLUGIN_ROOT}`, the variable that resolves to a Claude Code plugin's absolute directory path. It appears in the plugin-features reference of the command-development skill in Anthropic's plugin-dev plugin. According to that reference, bash commands handle spaces automatically, file references (written with the `@` prefix) work with spaces in paths, and "No special quoting needed" is the conclusion.